# Decision guide: `ant` CLI or Anthropic SDK?

Developers on Claude Platform can reach the Claude API from the Anthropic CLI (`ant`) or from an SDK. The rule of thumb is "CLI for the control plane, SDK for the data plane." The control plane is the set of relatively static resources that get defined, configured and debugged. The data plane is the dynamic traffic that an application generates while it runs.

**Is the resource an agent, environment, skill, vault or file?** It belongs to the control plane, so reach for `ant`. Work on these resources happens once per deploy or ad hoc, and the usual calls are `ant apply`, `list`, `retrieve`, `archive` and `--debug`.

**Is it a session or an event?** That is the data plane, so use the SDK from application code. These calls happen on every task or every turn: `sessions.create()` starts a session for a task, `events.stream()` streams its events, and `events.send()` sends events. Reacting to tool calls and integrating with a product also happen here.

**Should the definition live alongside the code?** Agents and environments are best kept as files in the repository, under `agents/` and `environments/` together with `claude-lock.json`. Sync them with `ant apply`, by hand or from CI, and inspect them from a terminal.

**Does one tool have abilities that the other lacks?** The choice does not turn on capability. The CLI and the SDK hit the same API, and `ant` has a subcommand for every Claude API resource. The split describes where a call lives: in the repo, CI and terminal, or in the application.